**Q: My understanding is that even if I tell Claude to skip confirmations, anything it writes to my apps through Zapier still needs my approval. Is that how the Small Business plugin works?**

Yes. The Zapier reference in the build-connector skill of Anthropic's Small Business plugin says every write gets an approval gate, regardless of what the owner asked for. Write actions, which create or change something in a connected app, get the same scrutiny as read actions plus that confirmation step. The reason given is that writes have real, often irreversible side effects. The reference also tells Claude to confirm the target of a write whenever there is any doubt about it.